**User consent for MCP tools**

MCP tools, the functions that a model calls and a Model Context Protocol server runs, may require user consent before they execute. Consent is something a tool may require, not a condition stated for every tool. Its purpose is to help ensure that users maintain control over the actions a model takes, such as sending a message or creating a calendar event.